**Q: I assume Claude Code at a telecom like Cox Communications is basically a tool for the software developers. Am I wrong?**

Yes, that assumption does not fit Cox. According to the Claude case study dated June 29, 2026, Cox Communications scaled to about 2,500 Claude Code users, and more than half of them were outside engineering. Engineers were therefore the minority of that group. For a sense of proportion, the same case study puts Cox's workforce at 15,000 employees. It also names getting people who had never written code to build safely as one of the challenges of adopting AI across a company of that size.